Auditing a Claude Sonnet 5.5 harness for lost `thinking` blocks turns up events that look suspicious yet leave the compared prefix intact: retried calls, regenerated answers, rewinds, checkpoint restores, branches, a latest turn edited and resent, and compaction or context editing done by the Claude API itself. Changing models belongs here too, since readability on the new model is settled by its own check. All of them stay out of a preserved-thinking break report under the label Tier 0, not an edit.